After running a sample billing ticket through a support agent, Lena, a student attending a workshop, has a polite reply on her screen and no idea whether it counts as a good one. She has been asking the person next to her to compare answers.

The customer-support breakout in Anthropic's agent-sdk-workshop repository includes a gold output reference for ticket T-1050, meant for calibrating results. It sets two typical outputs next to each other. A lazy system prompt, "You are a helpful customer support agent. Resolve tickets quickly.", produces a $149 refund with no account lookup. The careful starting `SYSTEM_PROMPT` in `config.py` produces a reply explaining that the past-due account was charged once for catch-up and once for the current invoice, plus an internal note and no refund.

Lena compares her agent's reply with both outputs to see which one it resembles.